**Q: I'm new to multi-agent sessions in Managed Agents. When one agent messages another, I see two similar-looking event types. What's the difference?**

They record the two ends of an agent-to-agent message. In Managed Agents (beta, Claude API), `agent.thread_message_received` is the delivery event: it is written to the target thread's input stream when the message arrives. Its counterpart, `agent.thread_message_sent`, is an observability event, emitted to the sender's output stream when the message is sent.

Both carry the message in a `content` array of text, image, document or redacted blocks. A redacted block is a placeholder for content withheld by Anthropic model policy. Each type can be used in the `types[]` filter of `GET /v1/sessions/{session_id}/events`.